**What happens when a Claude project holds a lot of content**

A Claude project can grow to as much as 10x its capacity without the user changing a setting or pointing Claude to particular files. As the knowledge base nears the context window limit, Claude shifts from loading all documents together to searching them and pulling in just the relevant parts, and response quality is maintained. The name for this is Retrieval Augmented Generation, or RAG. Users may notice an indicator showing it is on, though adding files and chatting work as before.